**The `gen_ai.usage.*` token attributes**

Four `gen_ai.usage.*` attributes report token usage on OpenTelemetry spans from the Claude API and the Anthropic SDK. All are integers, and each value covers the span's own step, such as the request or the model request.

* `gen_ai.usage.input_tokens`: input tokens, with cache reads and writes included
* `gen_ai.usage.output_tokens`: output tokens
* `gen_ai.usage.cache_write.input_tokens`: tokens written to the prompt cache
* `gen_ai.usage.cache_read.input_tokens`: tokens read from the prompt cache

Only some span types have them, `anthropic.messages.create` for one.